**Opening the app to other people: approved versus unapproved**

Opening the app to other people lifts the organization limit on an OAuth app for signing in with Claude (beta), and the outcome depends on Anthropic's approval. For an approved app, anyone can sign in after a few minutes. For an unapproved one, only test users can sign in until approval comes, and organization members who aren't test users lose sign-in. Up to 10 of them can be kept by adding them as test users in the same save.